A portfolio analyst reviewing prep docs for her firm's advisors wants to know which numbers in the tables were calculated and which were copied. For docs built by the `/pre-meeting` skill in Anthropic's Claude for Financial Advisors plugin, the rule for the Portfolio Review tables is narrow. Returns, benchmark returns, targets and current weights are quoted as the connected system returned them. Only the +/- and Drift cells are derived, each as the difference of the two quoted figures beside it.

When a figure didn't come back, it reads "— pending [connector]", and so does any +/- or Drift cell that needs it. The skill rules out an estimated return and a blank that reads as zero. The performance table's fee basis, net or gross, is the one that the system stated; otherwise it reads "— basis not stated by [connector]".